A dental supply distributor hosts its own ordering agents and has been letting them into its tool server with a password pasted into a config file. The team wants a proper server to decide who gets a token.

A self-hosted Claude Managed Agents deployment signs workload authorization grants, and Keycloak, an open-source identity and access management server, can run as the authorization server that accepts them. An administrator sets up a Keycloak realm once, adds its scopes and agents, and repeats the scope or agent steps for each new one.

Keycloak doesn't check three things in a grant: `typ`, `agent_id`, and `resource`. The setup steps make up for those missing checks, so the administrator can't skip any of them. Any Keycloak default that the steps don't change must stay as it is.